A claims trainee at an insurance firm was browsing Anthropic's GitHub repository anthropics/claude-cookbooks and found what looked like a complete internal rulebook for deciding car insurance claims. She wondered whether she could quote its rental limits in a study note for her job.

She should not. The file, `cost_optimization/assets/policy_manual.md`, is sample data. It presents itself as the "Auto Claims Adjudication Manual" of Acme Insurance, a company that is made up. Its header details, such as Document ID CLM-ADJ-2024.3 and an effective date of January 1, 2024, belong to the fiction. The same goes for form numbers like CLM-118 and for dollar figures like the $30/day rental limit or the $5,000 threshold for recorded statements. All of these are illustrative, so none of them should be cited as a real insurance rule.